**How soon will our new bucket start receiving data after we point a workspace at it? We want to schedule the production cutover.**

In Enterprise Frontier Safeguards (EFS, in beta), customer-owned storage means that your encrypted prompts, responses and model reasoning are written to a bucket in your own cloud account. When a new workspace, or a workspace that had no bucket, begins using customer-owned storage, the switch usually happens within 10 minutes, though it sometimes takes longer. The clock alone is therefore a poor signal. Watch the bucket for the first new object, and after it appears, wait another 10 minutes. Schedule your verification checks and the move to production around both the variable start and that extra wait.